A logistics company already runs its shipment tracker on AWS, and a developer there wants Claude to summarize delivery exceptions. She copies a working call from a side project that talks to the Claude API directly and assumes it will carry over unchanged.

Amazon Bedrock's `bedrock-runtime` endpoint fits a team that wants Claude served through Bedrock. It exposes Claude models through two AWS APIs, `InvokeModel` and `Converse`, and it uses AWS event-stream encoding. Because of that, a call to Claude on `bedrock-runtime` differs slightly from a direct call to the Claude API, and her copied code needs adjusting. She has two ways to make the call: one of Anthropic's client SDKs, which support Bedrock, or an AWS SDK such as `boto3` used directly. Either route assumes an AWS account with programmatic access configured.